New hires at an engineering consultancy can't log in to Claude Code, even with accounts in the company's own organization. Ana, who handles onboarding, learns that the login policy was edited by hand the day before.

The key to inspect is `forceLoginOrgUUID` in Claude Code's managed settings, the policy an organization deploys to every developer's machine. If that key is present but invalid, no organization is permitted to log in until the value is fixed, and that includes the one the administrator meant to allow.

A second organization-related key, `allowedAdminConsoleOrgUUIDs`, has its own fallback: an invalid value is treated as an empty list until fixed.

Ana asks the administrator to correct the value in the managed source that delivers it. For a file-based rollout on macOS, that is `/Library/Application Support/ClaudeCode/managed-settings.json`.